An agent that forced tool use, or that relied on an earlier computer use tool, could stop working after a switch from Claude Sonnet 5 to Claude Sonnet 5.5, which launched on September 28, 2026. Forcing tool use produced a 400 error, and the cause was a `tool_choice` of type `any` or `tool`. The computer use problem appeared on the Claude API and on Claude Models on Google Cloud (Google managed), where the newer model did not accept `computer_20251124`.